The classification prompt is the text sent to Claude for each support ticket that needs routing. It carries the customer's request and asks for two outputs. One is a summary of the request, limited to a single sentence. The other is the intent, the label that names what the customer wants. For a customer asking where to leave a good review, Anthropic's example prompt shows this answer:

```
<summary>The user seeks information in order to leave positive feedback.</summary>
<intent>Support, Feedback, Complaint</intent>
```